**Our chat app lets people fix a typo in a message they sent three turns ago. We resend the whole conversation afterward. Any trouble with that on Claude Sonnet 5.6?**

There can be, if the conversation you resend includes thinking blocks. Those are the content blocks of type `thinking` that Claude Sonnet 5.6 can place in its responses. The Messages API rule is that when you send such blocks back, everything that comes before them must stay exactly as it was. A corrected typo in an earlier user message is an edit to an earlier turn, so a request that still carries thinking blocks from after that message can fail with a 400 error.

Check any code that modifies history ahead of a returned thinking block before you move it to `claude-sonnet-5-6`.